**Interrupting a thread that has already stopped (Claude Managed Agents)**

*"A user clicked cancel a moment after the subagent finished its turn, so my interrupt arrived late. Did that break anything?"*

No. In Claude Managed Agents (beta), a `user.interrupt` is a no-op against a thread that is idle with stop reason `end_turn`, and the same holds for `budget_reached`. The late event changes nothing on that thread. It would have failed with a 400 only if `session_thread_id` had named a terminated thread.

An idle session does react in one case. On a self-hosted environment, a session sits `idle` when its worker fails the work item it claimed, and a `user.interrupt` then re-queues that work so the next worker claim retries it.